**Worked Example: From a Meeting to Assigned Work in monday**

This hypothetical scenario follows a marketing team through monday, the AI workspace listed in the Claude Marketplace as "Powered by Claude". The capabilities are those that monday's listing describes, and the team is invented for illustration.

**The meeting.** The team holds a planning call for a campaign. AI Notetaker, the monday feature for meetings, turns the call into notes and action items. According to the listing, those items can be acted on by the human team and by agents alike.

**The handoff.** The team lead gives one action item to an agent. monday offers two kinds, ready-made and custom, and the listing says that either joins the team and starts working right away. It describes the arrangement as running "an unlimited workforce for any job."

**The context.** monday's agents use Claude models and work where the customer's work lives. For that reason, the listing says, they already know the projects, owners and deadlines. In this example, those would be the campaign, the people responsible for it and its due dates.

**The individual task.** A copywriter keeps another action item for herself and turns to Sidekick, monday's personal assistant. The listing claims that Sidekick knows what a user is working on and helps the user get it done.

**The review.** When the agent's work comes back, the lead checks it. The listing's instruction for agents covers both ends of this cycle: "Assign and review them like any teammate."